A solo advisor worries that a business owner's private funds will soon ask for money the household may struggle to cover, but he has never set a minimum cash level for this client.

The cash flag in the alts-brief skill of Anthropic's Claude for Financial Advisors plugin covers this. It compares known or expected near-term capital calls (a fund's requests for committed money) with the household's current cash balance, shows the comparison, and flags calls that would pull cash below a reasonable buffer. When the advisor has supplied no threshold, the skill tells Claude to make the flag anyway. Claude states the buffer it assumed as a figure, measures the calls against that figure, and asks for the advisor's own threshold in the close of the brief. A missing threshold never causes the flag to be skipped or evaluated against no buffer.